Kwame coordinates volunteers for a food bank. An agent helps him plan shifts using saved notes, and he wonders what it was told about how to use those notes, and how long such directions may be.

Those directions are visible through the `anthropic_beta_deployment` data source of the Anthropic Terraform provider, currently in public beta. A deployment is a configured instance of an agent, and a memory store can be attached to its sessions. The read-only `resources.memory_store.instructions` attribute holds per-attachment guidance for the agent on how to use that store. The text is rendered into the memory section of the system prompt, which is how it reaches the agent. Its maximum length is 4096 characters.

```terraform
data "anthropic_beta_deployment" "shifts" {
  deployment_id = var.deployment_id
}

output "store_guidance" {
  value = data.anthropic_beta_deployment.shifts.resources[0].memory_store.instructions
}
```